A new Claude Code feature can need two starts before it shows, so one restart may not be enough to bring back a missing `/ship`, the command that opens pull requests. On a local machine, update first and restart, then restart `claude` a second time if the command is still absent. VS Code users update the extension and Desktop app users update the app, each followed by a new session. In a shell, the update step is `claude update`.